Two years into a thesis, a microbiology student is stuck and feels bound by decisions he made in his first month. The Parameter Fixation Strategy skill in Anthropic's bio-research plugin holds that such commitments are "Not Forever": parameters, the choices that define a project, can be unfixed mid-project when a scientist is stuck. Its unfixing exercise has him try releasing the system, the tool or the question while keeping the other two.

A related principle is "Flexibility = Resilience," because floating parameters, those left open to change, provide pivot options. The skill does not advise dropping constraints altogether. As a historical lesson, it says the best technologies emerged from working within constraints, and it cites Illumina as the example.